**The terminal's find box comes up empty**

An operations engineer presses `Cmd+f` to look for an error code that Claude Code printed minutes ago and gets no match. A tmux search fails too. He is in fullscreen rendering (a research preview), where the conversation lives in the terminal's alternate screen buffer, as `vim` does, and not in native scrollback.

To hand the text to the terminal, he presses `Ctrl+o` for transcript mode and then `[`. Claude Code writes the full conversation into native scrollback with all tool output expanded; a long session may pause for a moment. Now `Cmd+f`, tmux copy mode and other native tools can search or select it. This state lasts until he exits transcript mode with `Esc` or `q`, which returns him to fullscreen rendering. The next `Ctrl+o` starts fresh.